**What's the equivalent of `{"role": "user", "content": task}` for a Managed Agents session? Passing my prompt is the part I'm stuck on.**

In Claude Managed Agents (beta), the task travels as an event of type `user.message`, whose `content` is a list of blocks. With the Python SDK, open the session's event stream in a `with` block, send the event inside that block, and then read what comes back:

```python
with client.beta.sessions.events.stream(session.id) as stream:
    client.beta.sessions.events.send(
        session.id,
        events=[{"type": "user.message", "content": [{"type": "text", "text": task}]}],
    )
    for event in stream:
        if event.type == "session.status_idle":
            break
```

`session` comes from `client.beta.sessions.create()`, and `task` is your prompt text. Keep reading until `session.status_idle`, which means the agent has nothing more to do.